Two values are all that a garden-layout planner's developer needs to collect before her AWS key policy is finished, but she isn't sure which ID goes where.

The `key-policy.json` template for Claude's customer-managed encryption keys (CMEK), which put your own AWS KMS key to use in Claude, has exactly two placeholders:

```json
"AWS": "arn:aws:iam::<AWS_ACCOUNT_ID>:root"
```

```json
"kms:EncryptionContext:anthropic:org_uuid": ["<ORGANIZATION_UUID>"]
```

`<AWS_ACCOUNT_ID>` takes her company's AWS account ID. `<ORGANIZATION_UUID>` takes the Anthropic organization ID, a UUID entered without the `org_` prefix.

The organization ID can be copied from either of two places. In the Claude Console, it is on the Organization page at platform.claude.com/settings/organization. In claude.ai, it is on the **Organization and access** page under **Organization settings**. The account number `915198916910` elsewhere in the template is part of Anthropic's role ARN and is not a placeholder.